Sentiment directions tell a Claude ticket classifier when to prioritize customer sentiment and when not to. They address a known risk: when customers express dissatisfaction, Claude might prioritize the emotion over the underlying problem. A prompt for a router such as Anthropic's example on `claude-haiku-5-5` can include a direction like this one: "Ignore all customer emotions. Focus only on analyzing the intent of the customer's request and what information the customer might be asking for."